No edit to the tax-season-organizer skill would be required if the QuickBooks MCP connector began returning vendor payment records directly, because the skill, in Anthropic's small-business plugin, attempts the connector before anything else. When it returns only category totals, the data comes from a user's export instead, with EIN/SSN status, payment method, date, amount and payee name mapped from its columns. Totals and thresholds are then worked out exactly as for connector data. That export is the Transaction List by Vendor CSV.